**Decision Guide: Should You Dictate or Open Voice Mode in Claude?**

The Claude apps offer dictation, which converts speech to text in the message box and returns a written reply, and voice mode, a two-way spoken conversation. Find your situation below.

| Your situation | Use | Why |
|---|---|---|
| A long, messy request is already in your head | Dictation | Speaking beats typing for speed, and Claude understands rough phrasing. |
| The prompt needs a review before Claude sees it | Dictation | You can edit the text in the message box before sending. |
| You want a plan, table or draft | Dictation | A text response can be seen, copied and edited. |
| You are weighing a job offer, a business plan or a decision you cannot settle | Voice mode | Claude follows the whole conversation and asks questions that reveal what you are missing. |
| A meeting just ended and the details are fading | Voice mode | Claude tracks the pieces as you recall them, and you can request the decisions and action items as text later. |
| An interview, negotiation or hard conversation is coming | Voice mode | Claude can play the other side and ask follow-ups you did not prepare for. |
| You are learning a language | Voice mode | You hear the pronunciation and try it in a real exchange. Languages beyond English are in beta. |
| A dense document needs working through | Voice mode | Add it to the conversation, then ask what it says, what is missing and where you would push back. |

For a case that is not listed, start from where you stand. Knowing what you want to say or do means dictation, while figuring something out or practicing means voice mode. If that leaves you unsure, consider the output: reusable text calls for dictation, and a conversation calls for voice mode.